Seven of the 22 tools in one Claude marketplace plugin for loan officers have "partner" in their names. A pair covers enabling and disabling: `ncino_mortgage_enable_partner` and `ncino_mortgage_disable_partner`. One is named for invitations, `ncino_mortgage_send_partner_invite`. The remaining four are `ncino_mortgage_create_partner`, `ncino_mortgage_get_partner`, `ncino_mortgage_list_partners` and `ncino_mortgage_update_partner`. The plugin is nCino Mortgage LO MCP, which lets loan officers manage an nCino mortgage pipeline directly from Claude.